**Why vague bug reports waste iterations**

Wasted iterations and frustrating debugging are the result, according to Anthropic, when a developer tells an AI coding tool only "This isn't working" or "The button is too big." Such remarks leave the AI with no material to act on. The suggested remedy is to lean toward sharing too much context with Claude and to make feedback clear and actionable. Anthropic's guide on scaling agentic coding, in its advice on Claude Code rollouts, calls this problem the context gap.